**Safety Case and Transcript storage can be set now or later**

**Safety Case and Transcript storage** tells Anthropic where to send the Transcripts and Safety Cases that your team reads for an Enterprise Frontier Safeguards workspace (beta, Claude Platform). Selecting your bucket there is optional, and you can do it during setup or come back to it afterward. Leaving the value at **Not copied to your storage** has a consequence: Safety Cases then reach your team only if your organization has access to the Safety Cases API.